To keep a free tier affordable, the maker of a garden-shed design tool divides a $5 allowance three ways in a spreadsheet: one share each for the layout, materials and instructions helpers, all at the same assumed rate.

Claude Managed Agents (beta) counts differently. A session budget is a single cap shared by all of the session's threads, where each thread holds one agent's work. The three helpers draw on the same total. The amount is given in cents, so $5 is "500".

A flat rate also misleads, because each thread's cost is priced at that thread's own served model. A helper served by `claude-opus-5-5` is priced at that model, and one served by `claude-haiku-5-5` at its own. As the cap is reached, threads pause independently, so the interface should not expect all three to stop at the same moment.